**Closing the connections of a compromised tunnel**

To close a compromised MCP tunnel's connections in Claude Enterprise, an Owner opens https://claude.ai/admin-settings/tunnels, the **Tunnels** page of **Organization settings**, and finds the tunnel's three-dot menu. The step can't be undone, and it has a follow-up cost: the organization's connectors have to be added again later, using new URLs. The menu item that does this is **Archive**, and the engineer running the stack should hear as soon as it has been selected.